**Update Plugin (Claude API)**

Update Plugin, a beta Organization endpoint of the Claude API, changes which stored version of an organization-owned Plugin is served to members, for example to roll back to an earlier one. Using it pins the served version. After that, later uploads through the API are stored but no longer change what is served. Pinning cannot currently be undone, either via the API or in claude.ai.

```
POST /v1/organizations/plugins/{plugin_id}
```